**`validate_archive`: request errors**

`POST /v1/organizations/plugin_marketplaces/validate_archive` in the Plugins API (Claude Enterprise organizations only) reports what a synchronization would do with an uploaded `.zip` of a marketplace directory. It returns `400` when the body is not `multipart/form-data`, when the `archive` part is absent, appears more than once, or is not a file part carrying a file name, and when any other form field is included. It returns `413` when the `archive` part or the request's declared body length is over 32 MB. After a `413`, trim the archive or validate the repository by URL with `validate_repository`.